Gareth is a consultant whose workload swings from season to season. Paying yearly for Claude Pro appeals to him because it saves money, but he wants to know whether he could still end the subscription if his plans change some months in.

He can. A Claude Pro subscriber who has switched from monthly to annual billing is able to cancel the subscription at any time, and cancellation is done from the billing settings. The move to annual billing itself starts at Settings > Billing, where Gareth clicks "Adjust plan," selects "Get Pro annual plan," reviews the annual price, and clicks "Confirm subscription." For more about canceling, the Claude Help Center has an article titled "How do I cancel my paid Claude subscription?"